Code execution is available in Microsoft Foundry only for Claude deployments hosted on Anthropic, so a team running Claude Sonnet 5.6 hosted on Azure would need to change hosting to use it. The team deploys the Anthropic-hosted version of Claude Sonnet 5.6 as a separate deployment, which may live in the existing Foundry resource or a fresh one. It then points the application's `model` value at that deployment's name, and removes the Azure-hosted deployment once traffic has shifted over. These three steps are the procedure for migrating between hosting options, and they apply in the opposite direction too.